**If we just ignore an MCP tunnel in Claude Enterprise, does it clean itself up? And could we remove it now and restore it next quarter?**

No to both. A tunnel that you haven't removed still has a running tunnel stack, the part that you deployed on your cluster or host. Its tokens and its certificate authority (CA) also remain stored there until you go through removal.

Restoring isn't an option either, because removing an MCP tunnel in Claude Enterprise is permanent. Decide that you're finished with the tunnel before you start. When you are, an Owner or Primary Owner handles the claude.ai side, and you run the removal commands on every install of the stack.